**`appendPlugins` in Claude Code managed settings**

`appendPlugins` places an organization's mod after every mod that a user installed. In Claude Code, a mod is a plugin that runs code, and events such as the one fired before a tool runs are handed to each mod in turn. Because an appended mod comes behind the users' mods, it receives only the events they pass on, and it receives them in whatever form those mods passed them. Entries are ids made of the plugin name, `@`, and the marketplace name, such as `acme-guard@acme-tools`.